Two network calls per job feel wasteful to a developer at a solar installer, whose agent prepares site proposals. She merges them and, wanting both a proposal and a parts list, puts in two goals. Session creation fails with a 400.

Claude Managed Agents (beta) does allow one round trip: pass a single `user.define_outcome` event (a task plus rubric) in the session's `initial_events` array. It is the same event with the same rules as when sent later. More than one `user.define_outcome` in the array, or one lacking a `rubric`, rejects the whole create request with a 400. This Python version has exactly one, with its rubric:

```python
session = client.beta.sessions.create(
    agent=AGENT_ID,
    environment_id=ENVIRONMENT_ID,
    initial_events=[{
        "type": "user.define_outcome",
        "description": "Write the site proposal with a parts list",
        "rubric": {"type": "text", "content": RUBRIC_MD},
    }],
)
```